Claude Tag (beta) checks with the user before it first uses one of that user's own connectors, such as a calendar or drive, in a Slack channel. As Anthropic described it on September 24, 2026, when a user's request needs one of these personal connectors, Claude asks the user the first time. After that, Claude uses the connector in the Slack thread.